**Two request bodies to search for in client code**

A translation-memory tool for subtitlers starts each job by declaring the desired result and attaches a glossary using a numeric permission code. The team is moving self-hosted Claude Managed Agents from 0.16.0 to 0.20.0 and asks which of these payloads will survive.

Neither will, because releases after 0.16.0 changed both:

| Old payload | What happens | Send instead |
| --- | --- | --- |
| `user.define_outcome` event | Outcomes became unavailable, so it returns a `400` error | The task in a `user.message` |
| A number for a memory store's `access` | The numbers swapped meanings, so the other permission is granted with no error | `read_only` or `read_write` |

Timing matters for the first row. Outcomes that are still open at upgrade get no verdict, so let them finish before starting.